Every Friday, Tomás regenerates his project's status page by hand. He wants that one page to stay current without his involvement.

A cloud scheduled task in Claude Code handles this. The feature, formerly called routines and now in research preview, runs a saved prompt automatically in the cloud on Pro, Max, Ultra, Team, and Enterprise plans. His status page is an artifact, a page that Claude published. To keep a page current, Tomás gives the task the artifact he already published, so that runs update that page.

One Friday the page still shows the previous week's numbers. Tomás goes to claude.ai/code/routines and opens the run from the task's detail page. There he can answer a permission prompt if the run stopped to wait for one, or see what Claude couldn't change.